When a real estate firm decided to try Claude, its analyst Farid inherited a folder of instructions written for a different company's AI model, plus a few he had typed by hand. Rewriting each one himself would take days.

The Anthropic Console can improve prompts for him. It automatically refines them using advanced prompt engineering techniques. Anthropic says this is ideal for two cases, and Farid has both: adapting prompts that were originally written for other AI models, and optimizing hand-written prompts.

This differs from the Console's prompt generation, where a user describes a goal and Claude creates a prompt; improvement refines a prompt that already exists. Farid can run his old prompts through it, then use the Console's side-by-side output comparison to evaluate the results.